Before approving a new add-on for his team, an engineering manager asks a simple question: what exactly comes in the package? The add-on is Steadybit, a plugin in the Claude marketplace whose listing says it lets users explore systems, assess service reliability, design and run chaos experiments, and explain experiment runs.

He opens claude.com/marketplace/plugins/steadybit and reads the part headed "What's included." Two components appear there, named `get-started` and `steadybit`. The listing describes `get-started` as the one for getting a user started with Steadybit, for example right after connecting it. It describes `steadybit` as the one that uses the Steadybit MCP server for exploration, reliability assessment, experiments and run explanations. In his approval note he writes both names down, and points out that the second component shares its name with the plugin itself.